**Q: I'm getting a KeyError on `output["file_path"]` when I process an Edit result in Python. The input uses that name, so why doesn't the output?**

The two sides use different naming styles. In the Claude Agent SDK for Python, the `Edit` tool's input is snake_case, while its output is camelCase, so the key you want is `filePath`.

Alongside it you get `oldString` (the replaced text), `newString` (the replacement), and `originalFile`, which holds the file's contents before the edit or None. Two booleans describe how the edit went: `replaceAll` says whether all occurrences were replaced, and `userModified` says whether the user altered the proposed edit before accepting it.

```python
def describe_edit(output: dict) -> None:
    print(output["filePath"], output["replaceAll"])
    if output["userModified"]:
        print("The user changed the proposed edit")
```